**Finding the rates needed to estimate Claude API costs**

Estimating what a Claude workload will cost takes more than the base input and output price per million tokens. Requests sent through the Batch API carry a discount, and prompt caching has rates of its own, with cache reads priced at a percentage of base input that changes from model to model. A team comparing Claude Mythos 5.1 with Claude Sonnet 5.6, for example, needs each model's own figures. Anthropic collects the complete list, batch discounts and caching rates included, on the Claude Platform Pricing page at https://platform.claude.com/docs/en/about-claude/pricing.